Verse drafts at a greeting-card company run through a linked second organization that still lacks the safeguards its main organization has. It handles only rhymes and card layouts.

Accepting the terms for Enterprise Frontier Safeguards (EFS), in beta on Claude Platform, gives access only to organizations that don't process protected health information (PHI). The admin clicks **Change** at the end of the **Enterprise Frontier Safeguards** page in the Verification Portal (portal.anthropic.com) and answers the PHI question. If **Change** or the question is missing, the account team can help.

Anthropic keeps a record of the no-PHI answer. It keeps PHI out of the whole organization, blocks HIPAA readiness, and only Anthropic support can remove it. A company with both a Business Associate Agreement (BAA) and Legacy Zero Data Retention (ZDR) must not answer **No** for its current organization, which might already hold PHI.